**Glossary: terms you meet when submitting a Message Batch**

These terms belong to the Message Batches API, the part of the Claude API that processes many Messages requests asynchronously.

**`requests`.** The parameter that carries the list of entries in a new batch. Every entry has two parts, a `custom_id` and a `params` object.

**`custom_id`.** A label that you choose to identify one entry. It must be unique, between 1 and 64 characters long, and made only of alphanumeric characters, hyphens and underscores. The exact rule is `^[a-zA-Z0-9_-]{1,64}$`, so `invoice_0042` qualifies and `invoice 0042.pdf` does not.

**`params`.** The ordinary Messages API parameters for the entry, such as `model`, `max_tokens` and `messages`. The API validates this object asynchronously, and it returns validation errors once processing of the entire batch has ended. Sending the same request shape to the Messages API first shows whether the input is built correctly.

**`id` and `type`.** The batch's own identifier, for example `msgbatch_01HkcTjaV5uDC8jWR4ZsDV8d`, and the object type, which is `"message_batch"`.

**`processing_status`.** The stage that the batch has reached. A newly created batch reports `"in_progress"`.

**`request_counts`.** Five counters named `processing`, `succeeded`, `errored`, `canceled` and `expired`. Right after a two-request batch is created, `processing` is 2 and the other four are 0.

**`results_url`, `ended_at`, `cancel_initiated_at`.** All three are `null` in the creation response, which describes the batch and holds no model output.

**`created_at` and `expires_at`.** Timestamps for the batch. In the example batch above, creation is `2024-09-24T18:37:24.100435Z` and expiry is `2024-09-25T18:37:24.100435Z`, a gap of exactly one day.